**Q: I have a Mac at home and a Windows laptop at work. Is the m5-onboard skill Mac-only, and does the port I give it stay the same on both?**

The m5-onboard skill runs on macOS, Linux and Windows. It is part of the cwc-makers plugin in anthropics/claude-plugins-official and provisions M5Stack ESP32 devices such as the Cardputer-Adv.

Expect the port name to change between your two machines. The skill uses pyserial, a Python serial library, to look up ports, and pyserial abstracts that lookup. What you see still looks different on each operating system. The skill's instruction is to pass the port in whichever form its `detect.py` script reports on the machine you are using. `detect.py` is the script that handles port discovery and chip identification.